Conversations with Claude that can leap 20 or more blocks beyond their most recent cache write call for planning ahead. The prompt cache's backward search covers just 20 positions from a breakpoint and matches nothing except what previous requests stored, so an entry has to exist before the request that depends on it. To have one ready in time, include an additional `cache_control` breakpoint nearer that position from the beginning of the conversation.